`Fn::Select` in a CloudFormation error message, during an Enterprise Frontier Safeguards (EFS) storage deploy, means the stack's name is not `anthropic-storage-<RoleDigest value>`. `RoleDigest` is the 20-character parameter that makes the role names unique. The failed attempt changed nothing, so put the right value in both the stack name and the parameter. A stack that already exists under another name cannot take the template: keep it as it is and contact Anthropic. To fix `RoleDigest` itself before "Test setup" has passed, delete the stack and its unused bucket and redeploy.